**What `CompactBeforeNextTurn()` does when called**

`CompactBeforeNextTurn()` on the Anthropic Go SDK's tool runner (beta `compact-2026-09-04`, passed in `Betas`) only schedules a compaction. The runner first finishes the current turn, tool calls included, and a turn paused with `pause_turn` is resumed and completed. After that it requests a summary, replaces its message history with the compaction response that the API returns, and carries on. A second call made before the compaction runs replaces the pending one.

```go
runner.CompactBeforeNextTurn(anthropic.BetaCompactionConfigUnionParam{})
```